`org:admin` names the token that a header-rotation job should send when it updates a Claude API telemetry destination, the record that holds an observability platform's OTLP endpoint and its authentication headers. Issue the token for a service account with the admin role. API keys are a poor substitute: changes to destinations made with a Console Admin API key are refused every time, and other API keys are refused by default. After a refusal, the old header credentials stay in place, so span deliveries stop working once the observability platform revokes them.